**Q: If Claude runs out of output tokens while building tool arguments, I'd expect a parse error. Can I rely on that to stop the tool from running?**

You can't. The Anthropic Python SDK has a tolerant parser, and a tool input cut off by the token limit comes back as a valid partial object. For a `write_file` tool, running it could put incomplete contents on disk. The signal to use is the stop reason: when a streamed Claude API response contains `tool_use` blocks and `stop_reason` is `"max_tokens"`, leave the tool unexecuted.

```python
tool_uses = [b for b in response.content if b.type == "tool_use"]
if tool_uses and response.stop_reason == "max_tokens":
    raise RuntimeError("tool input truncated; retry with a higher max_tokens")
```

The remedy is to repeat the request with a larger `max_tokens`.